**Q: The TinyFish plugin has so many pieces that I honestly don't know which one to reach for. Is there something that helps choose?**

There is: `tinyfish-web`. This component of the TinyFish plugin in the Claude marketplace exists to pick the right TinyFish tool for a web task. It applies when a request involves the live web, and the TinyFish listing spells out examples: searching, reading pages, extracting data, filling forms, automating a site or working in a logged-in app. The plugin has separate components for such jobs, including `tinyfish-research` for search and page reading, `tinyfish-automation` for acting on websites and `tinyfish-authenticated` for signed-in sessions, and the role of `tinyfish-web` is to select the tool that fits.